**Decision guide: handling missing material in a `/claim-chart` patent chart**

Patent charts are often built from incomplete files. The `/claim-chart` skill in Anthropic's litigation-legal plugin (GitHub repository anthropics/claude-for-legal) gives Claude a specific instruction for each of four situations, and each one puts the gap on the page.

**Is the documentation for the accused product thin?** Mark the claim element `needs-evidence`, the label for cases where the available material does not tell. The skill calls this rule "No silent supplement", and it bars extrapolation from similar products.

**Is it unclear whether a reference counts as prior art?** Flag whether it qualifies under §102(a)(1), (a)(2) or (b), checking AIA versus pre-AIA cutoffs. If the answer is not obvious, mark the reference `prior-art-status: needs-evidence`.

**Did the user supply only the independent claim and say "chart the independents for now"?** Leave the dependent claims out, but name the ones that were dropped with this notice:

```
Asserted dependents [X, Y, Z] not charted in this run — request: rerun with `--include-dependents` or paste the dependent claim text
```

This exception is narrow. If the user's list of asserted claims includes dependents, the chart must contain rows for each of them.

**Can the doctrine of equivalents (DOE) row not be written?** In infringement mode, a DOE candidacy row normally holds a one-paragraph function-way-result sketch, flags for prosecution history estoppel and dedication-to-the-public risk on each element, and citations to the evidence that would support the equivalent. Two obstacles can block it: no accused-product evidence to ground function-way-result, or no prosecution history available. In either case, state the reason explicitly and route the row to `needs-evidence`. Skipping DOE silently is not allowed.